The launch checklist for a carpentry quote-writing app puts "read the billing terms" in the final week, after the build and just before workshops start paying for AI features from their own Claude accounts. Registering the app in Claude Platform is the first task on the list.

Those two items are in the wrong order. Charging a customer's Claude organization is done with Linked billing, a beta feature of Claude Platform OAuth that works through an OAuth app registered for the product. The developer accepts the Linked Billing Beta Terms (https://www.anthropic.com/legal/linked-billing-terms) at the moment of creating that app, so the reading belongs before registration. These terms set out how customers are charged. Claude Platform OAuth is prerelease software: endpoints, parameters and behavior can change during the beta, and it might not be suitable for production use.